Two descriptions and two API sets cover all four calendar permissions in Zoom's classic OAuth scopes. "View calendar" labels one pair with identical API sets, and "Manage calendar" labels another pair that likewise match each other. The classic scopes reference in the Zoom plugin (anthropics/knowledge-work-plugins) names the viewing pair `calendar:read` and `calendar:read:admin`, and the managing pair `calendar:write` and `calendar:write:admin`.